Olu writes for a garden supply company's website and has drafted a guide to soil preparation. Plenty of similar guides already exist, so he is unsure whether his version contributes anything of its own that a reader could check.

The `ai-content-evidence-worthiness` skill addresses that doubt. It belongs to SEO Toolkit & AI Visibility - Automations.app, a plugin found in the Claude marketplace on claude.com. According to the listing, the skill evaluates whether a page adds unique, verifiable information helpful to AI and human search. Both audiences are part of the evaluation.

The listing gives four inputs: the page draft, primary sources, original data and the audience task. In Olu's case, these would be his draft guide, the primary references behind its advice, any measurements the company collected itself, and a statement of what readers are trying to get done when they arrive.